A user of a data playground adjusts settings, looks at the result and then copies a generated prompt back into Claude. One page arrangement serves those three steps: controls run down the left, syntax-highlighted code or a visual diagram fills the upper right, and the prompt text with its "Copy Prompt" button occupies the lower right. This arrangement is the layout given in data-explorer, the template for queries, APIs, pipelines and structured configuration in Claude Code's Playground plugin.